**Production guidance for `prefix_mismatch_behavior`**

`prefix_mismatch_behavior`, found under `thinking.block_binding`, governs Claude Fable 5.2 requests that fail the prefix check, the test for edits to `system`, `tools` or earlier messages made before thinking blocks are resent. Its default, `"error"`, returns a 400 and should stay in production whenever a mismatch can only mean a bug in the application. With `"drop_block"`, the affected blocks are dropped and the request continues without that reasoning. That value needs the `thinking-binding-controls-2026-08-01` beta header and is meant as a stopgap while the edit is fixed, since dropping blocks can raise output tokens.